Claude Code 2.1.293 reverted two changes from earlier releases. One was the auto mode denial message change from 2.1.281, which told Claude that a denial covers the outcome, not only the exact command. The other was the 2.1.290 fix for cloud sessions staying asleep after a container restart lost a pending `/loop` wakeup or scheduled task. Once that fix was removed, Claude was no longer told and the session stayed asleep.